A coffee importer's shipment-grading agents are fed by a web app and by two worker processes that the developer launches from his own scripts. He wants to load a backup without risking the data he still has.

Self-hosted Claude Managed Agents sets an order for this. He first stops the clients and any workers that he started himself, which here means the web app and both scripted workers. Then he loads the backup into a database of its own, named with a `_restored` suffix, so that a failed load can't harm the current one.

The second database doesn't start with the first one's access settings. Any PostgreSQL role can connect to a new database and read its live session text. If the current database restricts `CONNECT` or has default privileges, he repeats those settings right after creating the second database.